# Containment in the claude-for-manufacturing NCR contract

A nonconformance report (NCR) is the formal record that something failed to meet its requirement. In the claude-for-manufacturing plugin, found in the GitHub repository anthropics/claude-plugins-official, the `ncr-writeup` skill emits the NCR and the `root-cause-capa` skill consumes it. Version 4 of the contract between them defines containment, the part of the report that says where the affected parts physically are.

`containment` is a list with one entry per location, sorted by urgency. The `location` field takes one of five values: `wip_at_machine`, `finished_goods`, `in_transit`, `at_customer` or `installed_at_customer`. An NCR addresses all five types, even when a location holds a quantity of zero. The contract's reasoning is that a reader takes an omitted location to mean "no parts there" rather than "not checked."

Seven fields are required on every entry: `location`, `qty`, `uom` (the unit of measure), `checked`, `action`, `urgency` and `source_ref`. Urgency is `immediate`, `same_day` or `routine`. Two more fields follow their own rules. The `owner` field must be present but carries a null value, so that it stays blank for assignment. The `customer` field is required for customer locations, and each customer gets an entry of its own.

The boolean `checked` separates verification from quantity. When it is false, nobody has verified that location, and this is not the same statement as `qty: 0`. The contract describes a location that nobody has walked yet as the most dangerous kind of containment entry, and it requires that such an entry never read as clear.